**`RequestParams` in MCP 2026-07-28**

`RequestParams` is the interface that the Model Context Protocol (MCP) specification, version 2026-07-28, uses for the params common to any request. It declares one field, `_meta`, whose type is `RequestMetaObject`. The field has no optional marker, so it is required. A `_meta` field is where MCP clients and servers attach additional metadata to their interactions.

```typescript
interface RequestParams {
  _meta: RequestMetaObject;
}
```